The single-agent-loop skill (anthropics/single-agent-loop-kit, from Anthropic) tells Claude what to do when the project folder is not a git repository: with the person's okay, run `git init` and commit the starting state first. The `single-loop/` folder is committed with it so that the plan travels with the code. If the repo ignores that folder, Claude says so at the first check-in. Eval results and traces are kept out of git unless the team wants them shared.